**How to let agents clone and push on a self-hosted Claude Managed Agents server**

A self-hosted Claude Managed Agents server starts with Git closed: it accepts no repositories, and agents can't push. These steps open it, using the YAML settings file (`compose.config.yaml` for Docker Compose, or the `server.config` value of the server Helm chart on Kubernetes).

1. **List the Git hosts.** Put each host that a session's repositories can be on in `git.allowed_hostnames` (`CMA_GIT__ALLOWED_HOSTNAMES`). Write exact hostnames, because wildcards aren't supported and an entry doesn't cover its subdomains. A bare hostname allows port 443, and `git.example.com:8443` allows only port 8443.
2. **Mark private hosts.** If a listed host resolves to a private address, repeat it without a port in `git.private_hostnames`, which exists only in the file. The server connects only to the public addresses of every other hostname.
3. **Choose the branches that agents can push to.** Each entry of `git.allowed_push_refs` (`CMA_GIT__ALLOWED_PUSH_REFS`) sits under `refs/heads/`. A trailing `/` allows every branch under the entry, and an entry without one allows a single branch.
4. **Set the commit author, if you want your own.** The defaults are `Claude` and `noreply@anthropic.com`. Set `git.commit_author_name` and `git.commit_author_email` together.

```yaml
git:
  allowed_hostnames:
    - git.example.com:8443
  private_hostnames:
    - git.example.com
  allowed_push_refs:
    - refs/heads/agent/
    - refs/heads/docs-update
  commit_author_name: Build Agent
  commit_author_email: build-agent@example.com
```

With this file, agents can push to any branch under `refs/heads/agent/` and to `docs-update`. A push that deletes a branch, or that changes something other than a branch, such as a tag, is refused whatever the list holds. Restart your servers after the edit and check that they started.